Size, limits, and model access all affect how many sessions a risk detection check reviews on a self-hosted Claude Managed Agents server. An oversized session is skipped, and sessions are also skipped when the check reaches a limit. Lost access to the model is a possible explanation if the shortfall keeps increasing. To see which sessions were affected, search the server log for strings such as `session left out`.